**Environment entries and the Claude Code auto mode classifier**

Environment entries describe your setup to the auto mode classifier, the model that reviews Claude Code actions in place of permission prompts. Several of its default block categories depend on these entries, such as sensitive remote targets and protected infrastructure-as-code (IaC) scopes, and you can narrow them to concrete names. For a location listed as a sensitive data location, the classifier blocks accessing it, copying data out of it, and sending its data to an audience that the entry excludes.